**`tools` edits that fail the prefix check**

The `tools` parameter of a Claude API request belongs to the prefix of every thinking block, meaning the content the block's reasoning was about. On models with preserved thinking, adding a tool, removing one, or rewording one mid-conversation makes existing thinking fail the prefix check. Gaining tools because an MCP server connected counts as well. To fix it, stop changing `tools` and add or remove tools in a system message, a `role: "system"` entry in `messages`.